Vault environment variables in Claude Managed Agents work with most CLIs that send their key in an HTTP request. Anthropic names the Browserbase, KERNEL, Notion, Ramp and Sentry CLIs as examples. Browserbase and KERNEL gave Managed Agents browser capabilities for the first time, so agents can navigate and interact with the web alongside their other tools.